The `claude-cli://` handler is the operating-system registration that lets a Claude Code deep link start Claude Code in a new terminal window. In an interactive `claude` session, Claude Code registers it when you send something, such as a message or `/help`; merely starting the session does not register it. An unregistered handler is the likely cause when clicking a deep link does nothing. Start an interactive `claude` session on that machine, send any prompt, exit, and click the link again.